Before connecting a Git marketplace, an admin may want to know what it contains, and an admin may likewise want to look through the files of a particular plugin version. For eligible Claude Enterprise organizations, Anthropic supports both checks: a version's files can be downloaded for review, and a Git marketplace's contents can be inspected ahead of connection. The tool that does this is the Plugins API.